Optiver's market-data evaluation gives models trade messages from several data feeds and asks which feeds are worth combining. The messages carry nanosecond timestamps that must be analyzed without losing precision. Humans and models alike often convert these timestamps to standard floating-point data types. The conversion rounds them and distorts the downstream analysis with a timing pattern that isn't real. Optiver is a global trading firm.